**Hedged requests: a remedy for variance and stalls**

Hedged requests (a second Claude API attempt begun at a deadline, with the first to finish kept) are expected to help mainly when the slow tail comes from stalls or from sampling variance, meaning that one run happened to go slowly and another may not. Where a task is slow because it is long, little gain is expected, as the second attempt has the same long job to do. Finding out why the slow tasks are slow comes before adopting the technique, which is only for operations safe to run twice.